**Q: The Claude API sent back `org_api_key_limit_exceeded`. I figured it means one of our workspaces has too many keys. Is that it?**

A: Not quite, because this error concerns the whole organization. `org_api_key_limit_exceeded` means that the organization has reached its limit of active API keys, and it comes with HTTP status 400. The workspace-level case has its own code, `workspace_api_key_limit_exceeded`.

The organization error's `details` field is an `OrgAPIKeyLimitExceededErrorDetails` object, which repeats the code:

```
error_code: "org_api_key_limit_exceeded"
details: OrgAPIKeyLimitExceededErrorDetails
  error_code: "org_api_key_limit_exceeded"
```